Two co-investigators disagree over how many goals and outcome measures their trial summary should carry; one has listed three main goals. The clinical-trial-protocol skill in Anthropic's anthropics/healthcare repository gives Claude counts for the Synopsis, the table in Section 1.1 of the protocol. The Objectives row is a bulleted list of 1 primary objective, 2-4 secondary objectives and 1-3 exploratory objectives if applicable. The Endpoints row, also bulleted, has 1 primary endpoint with measurement timing, 2-5 secondary endpoints with timing, and exploratory endpoints if applicable. Under those counts the pair would keep a single primary objective. Both rows carry the note "Must match Section 4 exactly". The skill's protocol outline titles Section 3 "Objectives and Endpoints" and Section 4 "Study Design".